A hospital billing specialist has two charts on her desk. One patient came through the emergency department and was then kept for monitoring overnight. The other was placed under monitoring without any emergency visit first. She wants to know if they are coded the same way.

They differ by one code under the procedure-coding skill in Anthropic's anthropics/healthcare repository. Hospital observation hours appear on its checklist for HCPCS Level II, the codes of one letter plus four digits for items CPT does not cover. When the note shows a patient was placed in or remained in observation status, the skill tells Claude to code the per-hour observation service. When the patient was placed in observation without a preceding ED visit, it adds the direct-referral code.

If both notes document observation status, both charts get the per-hour service, and only the second also gets the direct-referral code.